**Q: What sample questions should go in my prompt when I ask Claude Cowork to build an "ask anything" agent for engineers? I was going to list twenty how-tos.**

Aim for coverage of types instead: one example for each kind of question engineers actually ask. Three cover them: a how-to, an ownership lookup and a metric why. This prompt has one of each:

```
Build an internal "ask anything" agent for engineers. When someone asks "how do I get a staging API key," "what owns the orders table," or "why did deploys slow down last month," find the answer across our systems, cite the source, and tell them who to ask if you're not sure. Get one good answer first, then turn it into a shared skill.
```

The staging key is the how-to, the orders table is the ownership lookup, and the deploy slowdown is the metric why.